The new version of projects (beta) in Claude supports project tags with limits. Project tags, in beta on Claude Enterprise plans, label a project with a code such as `CC-1042` so that its spend can be reported by code. On the new version, only the project's creator can tag it, whereas other projects can be tagged by anyone with "Can edit" access. The Admin API can't tag these projects yet, and neither can organizations that require trusted devices.